The On-Call Kit from Anthropic (anthropics/oncall-kit) offers a rule of thumb for placing instructions. Anything that decides when or where work runs is a routine, meaning a scheduled instruction that lives in the Slack channel. Anything that decides how the work is done, and that a team would want reviewed before it changes, is a file. Paging thresholds are policy, so they live in git.